**Q: How does the claude-for-manufacturing geometry estimate guard a prior part's model when a new one is adapted from it?**

Through the optional `base_model_ref` field and a version check. On path B, where a different prior part's model is the starting point, `base_model_ref` records that model and the version it was opened at. The base model is never overwritten: after the run, the producer of the estimate reads the model's version again and stops if it moved.

The field applies to path B only. It is null on every other path, including a path B line that fell back to C2, the path that generates the model from the drawing.